A finance analyst at a software firm sees one total of tokens for a Claude request that did several rounds of work. She wants the usage split step by step to understand where it went.

The Claude beta Messages API reports this in `usage.iterations`, whose type is `BetaIterationsUsage`, a per-iteration token usage breakdown. It is an array in which each entry represents one sampling iteration with its own input and output token counts and cache statistics. Entries are told apart by their `type` field and come in four kinds:

- `BetaMessageIterationUsage`, for a sampling iteration
- `BetaCompactionIterationUsage`, for a compaction iteration
- `BetaAdvisorMessageIterationUsage`, for an advisor sub-inference iteration
- `BetaFallbackMessageIterationUsage`, for the fallback-model attempt of a server-side fallback request

Because one array can hold different kinds, she groups the entries by `type` before comparing their counts.